**Q: Our requests include a user profile ID for each customer. Won't that be enough to get Safety Cases once EFS is running?**

The user profile ID alone won't do it. When your company offers Enterprise Frontier Safeguards (EFS) to customers on Claude Platform, Safety Cases for those requests depend on storage. The bucket you connect in step 3 of the platform setup has to be able to receive both Transcripts and Safety Cases. A Transcript is a readable copy of prompts and responses. If no such bucket is in place, requests that carry a user profile ID produce no Safety Cases for you, so confirm what the bucket can receive before you connect it.